**`claude_code.llm_request` trace spans: new `gen_ai` fields**

`claude_code.llm_request` trace spans carry additional fields as of Claude Code 2.1.331. The release added the `gen_ai.usage.*` group along with two individual fields:

```
gen_ai.usage.*
gen_ai.response.model
gen_ai.operation.name
```

One detail matters when reading the usage numbers on these spans: the count in `gen_ai.usage.input_tokens` includes prompt cache tokens, so cached tokens are part of that figure.